Lucide, Heroicons, Phosphor and Font Awesome are open-source sets whose assets can be inserted through a plugin in the Claude marketplace. These four are given as examples of the open-source sets that the plugin supports, alongside the assets that come from Streamline itself. The plugin is Streamline Icons, made by Streamline.